Claude Tag, the product that adds Claude to channels in a team workspace like Slack, is available for Team and Enterprise accounts. Anthropic designed it with organizations in mind. An organization that uses Claude Tag has full control over how much access Claude gets to sensitive data and to tools.